**Local stdio MCP servers in Claude Code plugins**

A local stdio server is an MCP server that a Claude Code plugin starts with a `command`, like this `db` entry in the plugin's `.mcp.json`:

```json
{
  "mcpServers": {
    "db": {
      "command": "node",
      "args": ["${CLAUDE_PLUGIN_ROOT}/server.js"]
    }
  }
}
```

This kind of server runs in Claude Code, and it also runs in a Cowork session on your own machine in the Claude Desktop app. It does not run on claude.ai. A plugin that should serve claude.ai users as well references a remote server by its `https://` URL, and claude.ai and Cowork then offer that server to the user as a connector.